**Moved our MCP server to a new address. Do I need to touch the vault credential?**

*I updated the agent's `mcp_servers` entry in Terraform. I believed the credential was attached by name or ID, so I left it alone.*

Update the credential too. The API pairs a vault credential with an agent's MCP server by URL alone, with no name or ID involved in the match. In the Anthropic Terraform provider (beta), that means the `mcp_server_url` on your `anthropic_beta_vault_credential` must be the same URL as the one in the agent's `mcp_servers` entry.

With the agent pointing at the new address and the credential still holding the old one, the two no longer match. Whenever one URL changes, change the other to the identical value.